**A car-rental chat that patches old quotes**

When prices change during a conversation, a car-rental chatbot on Claude Sonnet 5.5 rewrites the earlier message that held the old quote. It turns thinking off for greetings and, on harder questions, shows the thinking summary live so customers see activity.

Moving to Claude Sonnet 5.6 (`claude-sonnet-5-6`), launched on December 21, 2026, touches all three behaviors:

- Editing a conversation's earlier messages can break on Claude Sonnet 5.6, as can editing its system prompt or tools.
- Turning thinking off can break, because thinking is always on for this model.
- Thinking summaries on Claude Sonnet 5.6 arrive after the reasoning ends, so the live display needs another progress indicator.

Anthropic provided a Claude Sonnet 5.6 migration checklist, and the developer should work through it before changing the model ID.